**I believed every model call in our Enterprise org hit our security endpoint. Why is there nothing from automated pull request reviews?**

Some features that Anthropic runs for your organization make their own model calls. Those aren't governed requests under Inference hooks, the Claude Enterprise feature that sends prompts to your AI security server, so your endpoint never receives them. They include:

* Claude Approvals (beta), which evaluates GitHub pull requests, including runs of custom classifiers that your repositories define
* Claude Security hosted scans (beta) of connected repositories
* Code Review (research preview) on GitHub pull requests
* The calls that build smart reports

Your organization sees the results of these calls. It doesn't see their transcripts.